**Q: Brand new to Claude Code. Is there a way to see what commands exist without memorizing them?**

Type `/` in the prompt and Claude Code opens a menu of the commands available to you. Keep typing letters after the slash and the list narrows to fit them.

That menu draws on several places at once:

- Commands built into Claude Code
- Skills, both the bundled ones and those that users write themselves
- Commands that plugins contribute
- Commands that MCP (Model Context Protocol) servers contribute

The list is not exhaustive. Some built-in commands appear only on certain platforms or plans, and a few available commands are deliberately left out of the menu and run when you type the full name.